**Q: How do I hook my Kotlin MCP server up to stdin and stdout? I tried typing `System.in` and I'm not sure of the right form.**

Use `StdioServerTransport` from the Model Context Protocol (MCP) Kotlin SDK. It takes the input side first and the output side second, as in the weather server tutorial (SDK 0.16.0):

```kotlin
val transport = StdioServerTransport(
    System.`in`.asInput(),
    System.out.asSink().buffered(),
)
```

Note the backticks around `in`, the `.asInput()` call on standard input, and `.asSink().buffered()` on standard output. The transport is then passed to `server.createSession(transport)`.

A warning comes with this transport: never call `println()` in a STDIO-based server. It writes to stdout by default, which corrupts the JSON-RPC messages and breaks the server. Log to stderr or to files instead.